**I like least-privilege keys, so our plugin publisher gets write access and nothing more. Any downside?**

There is one, and it appears when an upload fails. To learn whether a failed Plugins API upload was stored, your publisher has to look things up, for example by getting the plugin or listing its versions. Those checks are read requests. A key that both uploads and verifies therefore needs a read scope in addition to `write:plugins`.

The checks are worth the extra scope. No Plugins API endpoint accepts an `Idempotency-Key`, and a single version cannot be deleted, so a publisher that resends an upload unchecked after a `5xx` or a lost response can leave two identical versions behind.